A build engineer named Tomas runs `claude -p`, Claude Code's non-interactive mode, in a nightly job. One morning he finds that `~/.claude.json` on the build machine was damaged, and nobody was awake to repair it. He wants future jobs to recover and carry on.

With Claude Code v2.1.348 or later, he can set `CLAUDE_CODE_RESTORE_CONFIG_FROM_BACKUP` to `1`. `claude -p` then restores the damaged `~/.claude.json` from a backup and keeps running.

```bash
export CLAUDE_CODE_RESTORE_CONFIG_FROM_BACKUP=1
claude -p "Summarize last night's failing tests"
```

Two cautions apply. Whatever changed since that backup was made is lost. Also, putting the variable under the `env` key of a settings file does nothing, because Claude Code ignores it there, so Tomas exports it in the job's shell before launching `claude`.